**Component functions in the S&P Global tear-sheet skill**

The tear-sheet skill belongs to the S&P Global partner-built plugin in the GitHub repository anthropics/financial-services and produces company tear sheets as Word documents. It tells Claude to copy all of its docx-js component functions and constants into the generated Node.js script. Claude is then to call `createHeaderBanner(...)` rather than hand-build banner paragraphs and tables, to call `createSectionHeader(...)` for every section title without ever setting paragraph borders manually, and to pass `createFooter(date)` to the Document constructor's `footers.default` property.

```javascript
function createHeaderBanner(companyName, leftFields, rightFields)
function createSectionHeader(text)
function createFooter(date) // date: string (e.g., "February 23, 2026")
```